**A click landed just off the edge of my screenshot. My plan is to clamp coordinates, scroll amounts and waits to the nearest sane value. Good idea?**

Reject those calls rather than adjusting them. A clamped point clicks somewhere Claude never picked. The beta computer toolset in the Python and TypeScript SDKs sets no ceiling on `duration`, `repeat`, or `scroll_amount`, so bounds are your driver's job. Input your desktop shouldn't honor includes an off-screenshot point, a `wait` lasting several minutes, and a very large `repeat` or `scroll_amount`. Raise `ToolError` (throw it in TypeScript) for each:

```python
from anthropic.tools import ToolError

SCREENSHOT_SIZE = (1280, 720)

def check_point(coordinate: list[int]) -> None:
    x, y = coordinate
    width, height = SCREENSHOT_SIZE
    if not (0 <= x < width and 0 <= y < height):
        raise ToolError(f"[{x}, {y}] is outside the {width}x{height} screenshot")
```